Claude Code Desktop is the graphical way to run Claude Code, and it uses the same engine as the command-line interface (CLI). It is best for visual review, parallel sessions, and managed setup. Desktop provides a diff viewer, an app preview, and, with a supported plan, computer use, which lets Claude open apps and control the screen. It is the recommended choice if you would rather not use a terminal. If you are simply unsure where to begin, the suggested first step is to install the CLI and run it in a project directory.